**Q: Why did TAMKO aim its AI work at reliability ahead of inventory, R&D or pricing?**

The reason CEO David Humphreys gave Anthropic was the value of uptime. According to him, every point of uptime on one of TAMKO Building Products' roofing lines is worth about a million dollars a year when the company is sold out. That condition matters: the figure applies when TAMKO is sold out. Reliability therefore came first among the four business levers TAMKO chose for AI.

TAMKO reported gaining five points of uptime across its roofing lines in twelve months. Humphreys said the improvement came without extraordinary capital and without a meaningful change in maintenance staffing.